**Q: What shows up in the response when the advisor tool gets called?**

Two content blocks appear. The advisor tool (beta) in the Claude API lets an executor model, the one running your agent loop, consult a higher-intelligence advisor model for guidance. When that consult fires, the executor emits a `server_tool_use` block with `name: "advisor"`. An `advisor_tool_result` block follows it in the returned content.

Both blocks then live in your `messages` array alongside everything else in the conversation. That persistence matters later: if you remove the advisor from your `tools` array while these blocks remain in the history, the API returns a 400 on the next request, so they have to be stripped first.